**We're a Prometheus shop. What URL do I scrape for Claude Code metrics, and is it the same on our self-hosted runners?**

Turn on the Prometheus exporter before running `claude`:

```bash
export CLAUDE_CODE_ENABLE_TELEMETRY=1
export OTEL_METRICS_EXPORTER=prometheus
```

Prometheus can then scrape `http://localhost:9464/metrics`.

On a self-hosted environment, the answer depends on the runner's capacity. The session binds port 9464 only when the runner is at its default capacity of one. With a higher capacity, the runner re-exposes session counters and gauges on its own `/metrics` endpoint instead, so point your scrape job there.